**Q: Private OAuth authorization server, MCP server behind a Claude Enterprise tunnel. Decision tree before the connector gets added?**

This applies when the authorization server is inside your network or its source-IP allowlist blocks Anthropic. A route is a named entry in the tunnel config that points to a server.

- **It has no route:** set up OAuth sign-in through the tunnel instead of the standard connector steps.
- **It has a route, and you haven't published split metadata:** set the Tunnel OAuth configuration instead.
- **It has a route and split metadata:** use the standard steps, after confirming that `authorization_servers` in the MCP server's `/.well-known/oauth-protected-resource` lists the route's hostname. If it's missing, edit that document, or sign-in can fail.